Anthropic's Customer Marketing team drafts case studies in 30 minutes instead of 2.5 hours, according to the company's January 26, 2026 article on how its marketers build with Claude. Anthropic reported that the faster drafting saves 10 hours per week. Customer Marketing appeared in that article's list of teams across the marketing organization that were finding results similar to those of growth marketer Austin Lau.